Restricting which IAM roles the sessions of a Claude Managed Agents agent on Amazon Bedrock can take is not something the agent's own role setting does: a create-session request can name a different role. That setting is also a separate thing from the execution role of the session's sandbox. It supplies the role available to a session whose request names no role, and in the Anthropic Terraform provider it is the `execution_identity` argument of `anthropic_beta_bedrock_agent`.